A product management student is writing an essay on how much of an AI product's quality comes from the underlying model and how much from the company that builds on it. Michele Catasta, President and Head of AI at Replit, offers an analogy she can quote. "We need a high IQ level in our agent," he said in Anthropic's Replit case study. "Models are like the car engine, and we're building the entire car around it ourselves." In this picture Claude is the engine and Replit's software creation platform is the car. Catasta also says which part matters most for Replit's goal: "To remove the barrier of entry to coding, the power of the model is what makes the difference." The student should present this as Catasta's view.